Runtime behavior marks the boundary for one kind of incompatible change in Anthropic's Python client for the Claude API. When calls keep working at runtime and only the types seen by static analysis differ, the change can ship in a minor version of the `anthropic` package instead of waiting for a major one. A change that also broke running code would not qualify under this particular exception. The Anthropic Python SDK describes the category as changes that only affect static types.